**How do I give leadership a competitor scorecard that doesn't go stale?**

*I've always sent the teardown round as a fixed file. Competitors ship weekly, so it's out of date almost immediately. I built this one in Claude Cowork.*

A static teardown does age fast, so ask Claude to publish the scorecard as an artifact:

```
Publish that teardown scorecard as an artifact. Keep a "what changed since last quarter" note at the top.
```

Product leadership then has one link to check. To refresh it, re-run the skill you saved from the audit (a custom skill such as `/heuristic-audit`), or schedule that skill to run.